An engineer runs a migration agent on Claude Fable 5.1 that works through a large accounting codebase over many rounds of reading, editing and testing. She wants it to request unrelated files together throughout the run, and her only instruction about that sits at the very start of the conversation.

For long agent loops on Claude Fable 5.1, the placement of the parallel-calls instruction is specific: deliver it as a turn-scoped system message, and send it again after every round of tool results. The parallel-calls instruction is the prompt that tells Claude to make independent tool calls simultaneously, to go sequentially when one call's parameters depend on an earlier call, and never to guess missing parameters or use placeholders.

Her loop therefore gains one step. Each time it returns a batch of tool results to Claude Fable 5.1, it follows them with that system message.